# Timeline of one delete in the new projects experience

This timeline follows a Claude Enterprise project through a Compliance API delete. The project belongs to the new projects experience: it is one ongoing conversation in which Claude starts a thread for each task, and it holds remote sessions instead of chats.

**First, the export.** Three sources feed it: the project's sessions, the project's attachments, and the chats of the project's owner. The session part can have gaps, since the session list can omit some older sessions that the delete is still able to remove.

The owner's chats are queried without a project filter, because the chats that Delete project can affect may sit in any project or in none:

```bash
curl --fail-with-body -sS -G \
  "https://api.anthropic.com/v1/compliance/apps/chats" \
  --data-urlencode "user_ids[]=$OWNER_ID" \
  -H "x-api-key: $ANTHROPIC_COMPLIANCE_ACCESS_KEY" \
  -H "anthropic-version: 2026-10-21"
```

The owner's ID goes in `user_ids[]`, and `project_ids[]` is omitted.

**Just before the delete.** A read such as List projects returns the project. That observation is needed later if the delete result is unclear.

**The delete.** Delete project is called with a key that has `delete:compliance_user_data`. It is permanent. Its response does not say which chats were affected, which is why they were exported earlier.

**Afterward.** A 200 means the project is gone. If the last delete call ended any other way, Get project details is called with a key that has the read scope and covers the project's organization. A returned project has not been deleted yet. A 404 usually means it is gone, but only because the earlier read returned it. Without such a read, a 404 shows nothing about the outcome, and neither does a 403.